**Q: First week with the Claude API. I expected one string back, but Java gives me a collection from `content()`. Where are the reasoning and the reply?**

**A:** The response holds a series of content blocks, each a `ContentBlock`, and thinking and text arrive as separate block variants. Iterate over them and ask each block for both. The accessors return an `Optional`, so `ifPresent` runs only for the variant that matches.

```java
import com.anthropic.models.messages.ContentBlock;

for (ContentBlock block : client.messages().create(params).content()) {
    block.thinking().ifPresent(t -> System.out.println(t.thinking()));
    block.text().ifPresent(t -> System.out.println(t.text()));
}
```

Here `params` is your `MessageCreateParams`. In the Java SDK, expect empty thinking text by default on Fable 5/5.1/5.2, Mythos 5/5.1/5.2, Opus 4.7+ and Sonnet 5+, unless the request opts in with `.display(ThinkingConfigAdaptive.Display.SUMMARIZED)` on its `ThinkingConfigAdaptive` builder.